Two callers with different granted scopes can legitimately see different resources from the same Model Context Protocol (MCP) server. Version 2026-07-28 treats credentials as input that arrives with each request rather than as state attached to a connection, so filtering by them does not break the ban on per-connection variation. A server is therefore permitted (MAY), though not required, to tailor its answer to `resources/list` to the authorization on that request.